**Q: I've used plenty of extraction tools and expected a confidence score beside each answer. The claude-for-legal tabular-review spreadsheet includes one somewhere, right?**

It doesn't, and the omission is deliberate. The Excel Output Spec for the tabular-review skill in Anthropic's corporate-legal plugin tells Claude: "Do not write a confidence percentage column. It's not information. The state + quote is the signal." The state is the label on each cell, one of `answered`, `unclear`, `needs_review` or `not_present`. The quote is the supporting text, which is stored with its location in the cell comment and in the hidden `_source` column.